An October export at an accounting firm lists sessions for a clerk who says she only uploaded a file and kept talking in the same chat for a week. The developer of the firm's usage report suspects duplicate rows.

The older definition can explain it. Before the rule of November 20, 2026 reached a chat in Chat and Cowork unified, the Claude Enterprise Analytics API counted it as a session after it moved into a Cowork cloud session, a sandbox where Claude runs code. That held on later days too, and uploading some types of files could cause the move.

The new rule starts a session at Claude's first successful Bash command, file creation, or file edit on a UTC day. Pulling October again will not apply it, because activity from before a chat switched rules was not recounted.